# Timeline: Dynamic Workflows and Auto Mode in Claude Code, 2.1.154 to 2.1.160

Two features of Claude Code, Anthropic's agentic coding tool, changed across this run of releases. Dynamic workflows spread a task over many background agents. Auto mode is the mode in which a classifier evaluates Claude's actions.

**2.1.154.** Dynamic workflows first appeared. When asked to create a workflow, Claude orchestrates tens to hundreds of agents in the background so that larger and more complex tasks become possible, and the `/workflows` command lists the runs. Auto mode changed too. Its classifier got better at detecting data exfiltration, particularly bulk transfers of repository contents. In VS Code, auto mode stopped depending on the bypass-permissions setting to appear in the mode picker, and a dismissable notice on the new-session screen explained it the first time it was active.

**2.1.157.** At this point the word "workflow" in a prompt could trigger a dynamic workflow, and this release added two controls. A "Workflow keyword trigger" setting in `/config` stopped the word from starting one. Pressing backspace right after the trigger keyword dismissed the workflow request, the same as alt+w, where previously it deleted a character.

**2.1.158.** Auto mode reached Bedrock, Vertex and Foundry for Opus 4.7 and Opus 4.8. It was opt-in, enabled by setting `CLAUDE_CODE_ENABLE_AUTO_MODE=1`.

**2.1.159.** The release held internal infrastructure improvements with no user-facing changes.

**2.1.160.** The trigger keyword was renamed from `workflow` to `ultracode`. The word "workflow" stopped triggering a run, although asking for one in your own words still worked.